**Primitives for automating a workflow**

Developers who want to automate a workflow with an agent need basic components to assemble it from. Anthropic says it supplies those primitives, for whatever workflow is being automated, in a collection of tools that lets agents be built on top of Claude Code. That collection, described in Anthropic's article of September 29, 2025, is called the Claude Agent SDK.